Ranking code-review findings after the fact requires something to rank them by. A review prompt can supply it by asking the model to attach its confidence and a severity estimate to each issue:

```text
For each finding, include your confidence level and an estimated severity so a downstream filter can rank them.
```

The same prompt can tell the model which mistake is worse:

```text
Your goal here is coverage: it is better to surface a finding that later gets filtered out than to silently drop a real bug.
```

Both sentences belong to the coverage-oriented prompt language that Anthropic recommends for code review with Claude Opus 4.8.